**New to this: can I mark one user profile as ZDR-eligible and share it across all my qualifying customers?**

Each mark belongs to a single end customer, meaning a customer of yours whose eligibility you checked. To offer zero data retention (ZDR) on Claude Platform, you mark that customer as eligible on their own user profile, whose ID looks like `uprof_011CZkZCu8hGbp5mYRQgUmz9`. After that, send the profile's ID on every request you make for them. Because the mark covers only the customer you checked, don't reuse the profile for anyone else. Marking uses the `platform-efs-attestation-2026-11-05` beta.